Credentials for provisioning an MCP tunnel on Claude Platform (research preview) come from the environment, since `setup init` authenticates with Workload Identity Federation. The identity token arrives through a single variable, never both: `ANTHROPIC_IDENTITY_TOKEN` or `ANTHROPIC_IDENTITY_TOKEN_FILE`. The federation rule is named in `ANTHROPIC_FEDERATION_RULE_ID` and the organization in `ANTHROPIC_ORGANIZATION_ID`. A workspace can be added with `ANTHROPIC_WORKSPACE_ID`, which is optional.

```bash
export ANTHROPIC_IDENTITY_TOKEN=<identity-token>
export ANTHROPIC_FEDERATION_RULE_ID=<rule-id>
export ANTHROPIC_ORGANIZATION_ID=<organization-id>
```